While setting up a new laptop, data analyst Wen tries to register a local Model Context Protocol (MCP) server, a process that gives Claude Code access to a tool. She types her API key variable first and the server name right after it, and the Claude Code CLI rejects the name.

The order of arguments is the cause. In `claude mcp add`, the `--env` option accepts multiple `KEY=value` pairs. A server name that directly follows `--env` is therefore read as one more pair and rejected.

Wen fixes it by placing at least one other option between `--env` and the name. `--transport stdio` does the job:

```bash
claude mcp add --env KEY=value --transport stdio myserver -- python server.py --port 8080
```

With another option in between, `myserver` is read as the server name, and the command after `--` runs with `KEY=value` in its environment.